# Which Claude API compliance activity answers your question?

The endpoint `GET /v1/compliance/activities` returns many activity types. This guide matches common platform questions to the right type.

**Did someone set up a new Claude Console organization?** Use `platform_organization_created`, recorded when an owner of the organization creates one under the same parent organization. `admin_email` gives the initial administrator of the new organization, and `parent_organization_id` (for example "parent_org_01HX...") gives the parent of both.

**Has anyone asked to list a plugin publicly?** Such a request is a plugin directory submission, which asks for a listing in the public plugin directory. On the API platform it produces `platform_plugin_directory_submission_created`, `platform_plugin_directory_submission_updated` and `platform_plugin_directory_submission_deleted`, all with a `submission_id` like "psub_01HX...". Choose the created record to learn which plugin was submitted, because it has `plugin_name`. Choose the updated record for `status`, the state of the submission after that update.

**How much credit was added, and of what kind?** Use `platform_prepaid_credits_purchased`. Read `amount_minor_units` together with the ISO 4217 `currency` code, since the credit granted is expressed in that currency's smallest unit, such as cents for "USD". Then read `purchase_path`: API Console prepaid credits show `api_credits`, extra usage credits on a subscription plan show `usage_credits`, and `unspecified` is also a listed value.

**What happened to a service account?** Creation, modification and archiving map to `platform_service_account_created`, `platform_service_account_updated` and `platform_service_account_archived`. The tagged `service_account_id` ("svac_...") on each one links them to a single account.